# Prompts in the Model Context Protocol

The Model Context Protocol (MCP) connects a client application to a server, and one of the things an MCP server can offer is prompts. An MCP prompt is a reusable set of user and assistant messages. The server defines it once, and clients can invoke it whenever they need it.

A useful way to think about an MCP prompt is as a pre-built workflow. The server has tools and resources, and a prompt combines them to accomplish one specific task. Rewriting a document in Markdown is an example of such a task.

The work is divided between two sides. Prompt logic, meaning the definition of the messages, lives on the MCP server. Execution belongs to the MCP client and to Claude. Because of this division, it is easy to build a sophisticated workflow with several steps and let a user start it with a simple command.

For a client to take part, it has to implement prompt functionality, which consists of two abilities:

1. **Listing.** The client asks the server for all the prompts that are available.
2. **Retrieving.** The client asks for one specific prompt and receives it with variables interpolated, which means that the values the client supplied have been placed into the prompt text.

Listing tells the client which workflows the server offers. Retrieving produces the messages for a particular run of one workflow, filled in with the values for that run.